**`claude_artifact_folder_created`**

`claude_artifact_folder_created` is the activity that the Claude Compliance API activity feed (`GET /v1/compliance/activities`) returns when a folder for artifacts was created, either inside another folder or in none. `claude_artifact_folder_id` identifies the new folder with a tagged ID of the form "cfld_...". `parent_claude_artifact_folder_id`, also a "cfld_..." ID, names the folder that the new one was created directly inside. That parent field is absent when the folder was created in no other folder.